At the top right of the Claude Console's Rate limits page, **Request higher limits** opens a form for organizations on Claude Models on Google Cloud (Anthropic managed). An organization may send it once every 24 hours. Anthropic Support reviews the request and answers at the one address entered in **Contact email**. With HIPAA readiness enabled, a zero data retention (ZDR) arrangement, or customer-managed encryption keys (CMEK) turned on, the form isn't usable: the page displays **Contact sales**, or the form shows an error on sending.